AWS's token-generator libraries mint short-term API keys for Claude Platform on AWS, with versions for JavaScript, Python and Java. Each one reads AWS credentials through the standard provider chain and returns a time-limited token, which is sent as `Authorization: Bearer <token>`. The default lifetime is 12 hours. The actual lifetime is capped at the shortest of three limits: the duration you request, the expiry of the AWS credentials, and 12 hours.